**Five short cases in EFS eligibility on Claude Platform on AWS**

Enterprise Frontier Safeguards (EFS) is a beta offering for eligible organizations only. Each case gives an organization's starting state and the ruling that applies.

**Case 1: not yet approved.** Anthropic hasn't approved the organization, and the **Enterprise Frontier Safeguards** card in the Verification Portal shows **Apply**. *Ruling:* apply first. Had the Anthropic account team already granted access, the organization could skip accepting the terms.

**Case 2: HIPAA readiness is on.** *Ruling:* this organization can't get EFS. The conflict also runs the other way. EFS access requires a record at Anthropic that the organization doesn't process protected health information (PHI), and that record rules out HIPAA readiness for it.

**Case 3: a Business Associate Agreement (BAA) with Anthropic.** *Ruling:* on Claude Platform on AWS, the BAA by itself doesn't block EFS, although EFS isn't covered under the BAA. If the company also has Legacy Zero Data Retention (ZDR), it should use EFS in a new organization. It must not confirm that the current organization is free of PHI, whether in the Verification Portal or through the account team.

**Case 4: enrolled in an Anthropic access program.** *Ruling:* it depends on the program. The Cyber Verification Program can be combined with EFS, but some other programs can't. Tell the Anthropic account team or Anthropic support which programs the company's organizations use.

**Case 5: wants to offer EFS to its customers.** *Ruling:* EFS is for internal use only until Anthropic approves the company to offer it. A company that offers EFS gets different rules for Access Transparency, the record of Anthropic personnel access to the data it covers. Those rules hold only in the organization that carries the customers' traffic.